**"Uploading" PDFs to Claude via the API (Claude Cookbook notebook)**

"Uploading" PDFs to Claude via the API is a Claude Cookbook notebook that Anthropic published on August 15, 2023. It takes the PDF upload feature of Claude.ai and mocks up the same capability in code, using the Claude API through the Anthropic Python SDK. After building the upload step, the notebook tests it by having Claude summarize a long PDF. Its stated scope is processing and summarizing PDF documents with the Claude API, including the encoding needed to send the file.